A team lead planning a lunchtime workshop on better document search needs to tell attendees what laptop to bring, how long to block out, and what budget to request.

The Claude Cookbook guide "Enhancing RAG with contextual retrieval," published September 13, 2024, lists its requirements. Each machine needs Python 3.8 or later, at least 4GB of available RAM, and roughly 5-10 GB of disk space for vector databases. Docker, installed and running, is optional and serves the BM25 search portion. The guide estimated 30-45 minutes to complete and about $5-10 in API costs for a run through the full dataset. Attendees should have intermediate Python skills, a basic grasp of Retrieval Augmented Generation (RAG), which lets Claude answer from a document collection, familiarity with vector databases and embeddings, and basic command-line ability.